An astronomy club's observing planner sometimes makes several remote lookups in one reply, and the developer wants an expandable card that shows each question next to its answer. Pairing them by order feels fragile.

With the MCP connector (beta), the Claude Messages API calls tools on remote Model Context Protocol servers and reports both halves in the response. The call appears as an `mcp_tool_use` block and the output as an `mcp_tool_result` block:

```json
[
  {
    "type": "mcp_tool_use",
    "id": "mcptoolu_014Q35RayjACSWkSj4X2yov1",
    "name": "echo",
    "server_name": "example-mcp",
    "input": { "param1": "value1", "param2": "value2" }
  },
  {
    "type": "mcp_tool_result",
    "tool_use_id": "mcptoolu_014Q35RayjACSWkSj4X2yov1",
    "is_error": false,
    "content": [{ "type": "text", "text": "Hello" }]
  }
]
```

The result's `tool_use_id` repeats the call's `id`. To build the cards, the planner indexes calls by `id`, then attaches each result to the call whose `id` equals its `tool_use_id`.